**Incident review: a 400 error after deleting old screenshots**

**Setup.** An agent used the computer use toolset (`computer_toolset_20260801`) to enter invoices in a desktop application. It ran on a Claude model with preserved thinking. Because each screenshot adds roughly 1,000–1,800 input tokens and the Claude API limits image count and request size, a developer added code that pruned the history, removing older screenshots.

**Failure.** The first request after pruning returned a 400 error.

**Cause.** On a model with preserved thinking, taking a screenshot out of the history invalidates every thinking block that comes after it and is already in the history. The request still contained those blocks, and such a request can be rejected with a 400. Pruning is the recommended approach only for models without preserved thinking.

**Preferred fix.** Replace pruning with on-demand compaction, currently in beta, which is the recommended way to shorten history on these models.

**Fallback when compaction can't be used.** Prune several screenshots at a time and drop the invalid blocks. The API drops them when the first pruned request, and every request after it, sends the `thinking-binding-controls-2026-08-01` beta header along with this setting:

```json
{
  "thinking": {
    "type": "adaptive",
    "block_binding": {
      "prefix_mismatch_behavior": "drop_block"
    }
  }
}
```

**Caveats recorded.** After the drop, a model with preserved thinking continues without that earlier reasoning, which can cost more output tokens. Also, `"drop_block"` does not work when `thinking.type` is `"disabled"` or `"between_tools"`. An application that uses one of those values, on a model that accepts it, must itself strip every `thinking` and `redacted_thinking` block that follows the earliest pruned screenshot.